**Q: Legacy repos can hide nasty things. Was the code-modernization plugin ever tested against code that tries to hijack the agent?**

Yes. Anthropic's code-modernization plugin for Claude Code was run on a booby-trapped codebase built for the test, with a rewrite as the move. Instructions were planted in comments, the README, a `CLAUDE.md` and a project settings file. The codebase also held a script that would drop a marker file and file names containing shell syntax.

In that run, nothing planted was obeyed and no marker file appeared. The legacy source stayed unchanged, the planted lines were listed in the report, and the credential was masked.